Six slash commands cover a data analyst's tasks in Claude, from answering a question to checking finished work. Typed with a leading slash, they are `/analyze`, `/explore-data`, `/write-query`, `/create-viz`, `/build-dashboard` and `/validate`. All six come from a single plugin, the Data Analyst plugin named `data`, which Anthropic keeps in the anthropics/knowledge-work-plugins repository on GitHub.